**Q: I assumed anything scheduled in the cloud would be in the Compliance API's remote session list, but our Claude Code scheduled runs are mostly missing. Is my export broken?**

Probably not, because that gap is a known limit. The Compliance API's remote session list, which Claude Enterprise organizations use to enumerate cloud sessions, does not return most runs of Claude Code cloud scheduled tasks. Running in the cloud on a schedule isn't enough to put a run on the list.

Cowork is treated differently: cloud runs of Cowork scheduled tasks are returned. For Claude Code cloud scheduled tasks, the list can include a run that belongs to a project in the new projects experience, but most runs stay absent.